A frontend contractor's pull request has been open since Monday. This morning the client merged a change to its approval rules, but the **Claude Approvals** check on her pull request still shows the old result. She is about to close it and open a copy.

That isn't needed. Open pull requests get the new rules in `.claude/approvals.yml` from their next evaluation, and she can ask Claude Approvals for one now by commenting on the pull request:

```text
@claude approvals rerun
```

Approvals then evaluates the pull request with the policy files on the default branch. One caution applies: after a policy change merges, Approvals can read the earlier copy for a few minutes more, so a rerun right after the merge may still use the old rules.